**Three ways to exercise a Kobiton device, compared**

The Testing plugin in the Claude marketplace has three skills that put Kobiton mobile devices to work: drive-automation-session, run-interactive-session and run-automation-suite. They differ in what the user brings and in how the work is carried out.

| Skill | What the user brings | How it works |
|---|---|---|
| drive-automation-session | A natural-language intent and a device that is already reserved | Opens an automation Appium session directly against the Kobiton WebDriver hub and runs an observe-decide-act loop |
| run-interactive-session | Intents in natural language | Translates them into CLI (command-line interface) commands |
| run-automation-suite | Local Appium test scripts | Guides the user through app upload, device selection, capability parsing and local execution |

The first two skills both start from ordinary language, so the mechanism is what separates them. In drive-automation-session, the session goes straight to the WebDriver hub, and progress comes from a cycle of observing, deciding and acting. The listing describes its target as an already-reserved device. In run-interactive-session, which is built for interactive testing, the user's intents become CLI commands. Those commands include WebDriver actions (find elements, type, click, swipe) and device operations such as adb shell.

Of the three, run-automation-suite is the one that starts from existing code. It takes Appium scripts kept on the local machine and runs them against Kobiton devices. According to its listing, it should be used for requests such as running mobile tests or validating an APK, which is an Android app package.